**A cleanup notice appears after the test verdict was sent**

Your test runner prints one more line a minute after you gave Claude the outcome. Discard it, because nothing may follow the block that closed the call. When you later shorten the conversation, note that the outcome block depends on earlier ones: while it remains in `messages`, so do Claude's original call and the first result with `status: "running"`. With async tools on the Claude Messages API, the block that closes a call in this way is its final result.